**Annotated listing: one variable, three measurements**

This Python program uses the Anthropic SDK to call the Claude Messages API once per effort level on `claude-opus-5-6`. Effort determines how many tokens Claude puts into a response.

```python
import time
import anthropic

client = anthropic.Anthropic()
prompt = "Should a small team adopt a monorepo? Answer in under 200 words."

for effort in ("low", "medium", "high", "xhigh", "max"):           # A
    started = time.monotonic()                                     # B
    response = client.messages.create(
        model="claude-opus-5-6",
        max_tokens=16000,
        output_config={"effort": effort},                          # C
        messages=[{"role": "user", "content": prompt}],
    )
    seconds = time.monotonic() - started
    details = response.usage.output_tokens_details                 # D
    thinking = details.thinking_tokens if details else 0
    output = response.usage.output_tokens                          # E
    print(f"{effort}: {output} output, {thinking} thinking, {seconds:.1f}s")
```

**A.** The tuple runs from the lowest level to the highest. Support for `xhigh` and `max` varies by model, so a different `model` value may require deleting entries that the model doesn't offer.

**B.** A `time.monotonic()` reading is taken before the call and subtracted from a second reading afterward, which yields the elapsed seconds for that level.

**C.** Effort travels inside the `output_config` parameter under the key `effort`. Nothing else changes between iterations: the model, the `max_tokens` value of 16000 and the messages stay fixed, so effort is the only setting under test.

**D.** The thinking count sits one level down in the usage data, at `response.usage.output_tokens_details.thinking_tokens`. The conditional falls back to 0 when the details are absent, and the loop continues instead of failing on the attribute lookup.

**E.** The output count is directly on the usage object, as `response.usage.output_tokens`.

Each pass prints one line containing the level, output tokens, thinking tokens and time.